A customer success manager keeps hearing the same grumble from accounts but has no feature in mind, only a feeling that new users give up early. He assumes he must work out a solution before asking Claude to draft anything.

He does not need one. The write-spec skill of Anthropic's product-management plugin, which writes product requirements documents, begins by asking what the user wants to spec, and it accepts four kinds of starting input:

- a feature name, such as "SSO support"
- a problem statement, such as "Enterprise customers keep asking for centralized auth"
- a user request, such as "Users want to export their data as CSV"
- a vague idea, such as "We should do something about onboarding drop-off"

His hunch matches the fourth kind, so he can pass it to `/write-spec` as it stands.